**Q: `system.message` mid-session in Claude Managed Agents: works on any model?**

No. Sending a `system.message` event in the middle of a session works only on a short list of newer models. Events are the two-way messages of a Claude Managed Agents session, and `system.*` events are among those you send, alongside `user.*` events. A session is one running instance of an agent, and the agent's configuration sets the model, so check that model before relying on a mid-session `system.message`. This limit is recorded in `cma-primitives.md` in the anthropics/launch-your-agent repository, refreshed on 2026-09-21. That file says the live public docs win if anything in it has drifted, so confirm the supported models there.